**`terraform apply` for our Claude EFS bucket bailed out and created nothing. What would make it refuse like that?**

The Enterprise Frontier Safeguards (EFS) setup file stops on purpose in three situations.

1. **Separate AWS partition.** AWS GovCloud (US), China and other separate parts of AWS are rejected, because the Anthropic AWS account that the IAM roles trust exists only in the standard regions.
2. **Name collision.** The S3 bucket name is already taken, whether in your AWS account or in anyone else's.
3. **Region mismatch.** `AWS_REGION` or your AWS profile sets a region that differs from the `region` variable you passed.

For a first apply, set `AWS_REGION` and `region` to the region in the Claude Console's command, with credentials for a standard AWS account.